# Constructor options of the browser and computer toolsets

The Anthropic Python and TypeScript SDKs include two beta toolset classes. The browser toolset connects Claude's browser use tool to a browser, and the computer toolset connects the computer use tool to a desktop. Each is configured through its constructor, and an option means the same thing in either language even where the spelling differs.

| Python | TypeScript | Purpose | Browser | Computer |
| --- | --- | --- | --- | --- |
| `configs` | `configs` | Selects the enabled members | Yes | Yes |
| `confirm` | `confirm` | Callable that approves or refuses each call | Yes | Yes |
| `tool_configs` | `toolConfigs` | Fields for the `tools` entry, for example `cache_control` | Yes | Yes |
| `url_policy` | `urlPolicy` | Your URL policy | Yes | No |
| `file_policy` | `filePolicy` | Upload roots and download path exposure | Yes | No |
| `_browser_state` method | `browserState` | The state report | Yes | No |

A member is one of the individual tools inside a toolset, such as `navigate` for the browser or `left_click` for the desktop. The two similarly named options work at different levels: `configs` determines which members are on, whereas `tool_configs` puts fields on the toolset's entry in the request's `tools` list.

Three settings are specific to the browser. The SDK invokes the URL policy ahead of every `navigate` to a URL. The file policy governs the upload roots and the exposure of download paths. The state report is supplied differently by language: Python uses a method named `_browser_state`, and TypeScript uses `browserState`.

All of these choices are final for the instance, since an option cannot be altered after construction. An application therefore settles its enabled members, policies and approval callable before creating the toolset.

Python additionally has async variants of both classes, named `BetaAsyncAbstractBrowserToolset20260801` for the browser and `BetaAsyncAbstractComputerToolset20260801` for the computer.